The lead engineer at a wine-subscription service is writing an access request so that a colleague can manage Claude's Slack settings from Terraform. What should it ask for?

Managing Claude Tag (Claude in Slack) with Anthropic's Terraform provider relies on the Claude Tag API, a beta available only to Claude Enterprise organizations. Beyond the Claude Tag API prerequisites, two things are needed.

The first is an Enterprise Admin API key. The provider reads it from the `ANTHROPIC_API_KEY` environment variable:

```bash
export ANTHROPIC_API_KEY="your-enterprise-admin-api-key"
```

The key must have the `read:claude_tag` scope. Since the colleague will apply changes, the request should also include `write:claude_tag`.

The second is an installed and configured provider. In the provider block, `organization_id` is set to the ID of the wine service's Claude Enterprise organization.